**Why members can lose a plugin that was previously allowed**

Members of a Claude Enterprise organization can lose access to a served plugin version that had been allowed in claude.ai despite a failed content scan. This happens when the allowance ends and the scan then reads `fail` or `unknown`, two assessments that cause a served version to be withheld. To see which verdict applies, read `content_scan` through the Plugins API. Once the version is no longer allowed, that object reflects whatever its most recent completed scan concluded.